A startup's first in-house lawyer has a due date on screen for a state annual report and wants to put it on the calendar and plan around it. He asks whether the date can be trusted as shown.

The date comes from the entity-compliance skill in the corporate-legal plugin of Anthropic's claude-for-legal repository, which uses a filing deadline reference table. The skill states that this table is not legal advice and may not reflect current requirements, and it says to confirm all deadlines before relying on them.

The reason is timing. The table reflects publicly available requirements as of the skill's build date, and state filing requirements and due dates can change. The skill directs him to confirm with his registered agent or directly with the relevant Secretary of State, and it treats an agent's compliance calendar as authoritative for his specific entities.